**Can someone show a working Python example that prints Claude's reply live with the Agent SDK?**

This script for the Python Claude Agent SDK turns on partial messages and writes each text chunk as it arrives:

```python
from claude_agent_sdk import query, ClaudeAgentOptions
from claude_agent_sdk.types import StreamEvent
import asyncio


async def stream_response():
    options = ClaudeAgentOptions(
        include_partial_messages=True,
        allowed_tools=["Bash", "Read"],
    )

    async for message in query(prompt="List the files in my project", options=options):
        if isinstance(message, StreamEvent):
            event = message.event
            if event.get("type") == "content_block_delta":
                delta = event.get("delta", {})
                if delta.get("type") == "text_delta":
                    print(delta.get("text", ""), end="", flush=True)


asyncio.run(stream_response())
```

`StreamEvent` is imported from `claude_agent_sdk.types`, while `query` and `ClaudeAgentOptions` come from `claude_agent_sdk`. The checks narrow from the message class to the event type `content_block_delta` and then to the delta type `text_delta`, which holds the text. The values are read with `.get()`, and `end=""` with `flush=True` prints the chunks on one running line without delay.